**My Claude Code fullscreen display went half blank. Do I have to `/clear` and lose everything?**

No. In fullscreen rendering (a research preview), `/clear` starts a new conversation, which isn't what a display glitch calls for. Press `Ctrl+L` instead. It redraws a garbled or partly blank screen and leaves both the conversation and whatever you've typed in place.

`Cmd+K` has the same effect as `Ctrl+L`, provided your terminal passes that shortcut through to Claude Code. iTerm2 doesn't: it handles `Cmd+K` itself and clears its own screen, after which Claude Code notices the cleared screen and repaints the conversation.

Older builds differ. From v2.1.260 until v2.1.280, these keys cleared the screen, and before v2.1.238 two presses of `Ctrl+L` within two seconds ran `/clear`.